**Q: We route computer use tasks among Claude Opus 5.5, Sonnet 5.5, Fable 5.2 and Mythos 5.2. Where do our old tool versions keep working?**

Count on `computer_20251124` only on Amazon Bedrock.

- Claude Opus 5.5 accepts only `computer_toolset_20260801` on the Claude API and Google Cloud, and still accepts `computer_20251124` on Bedrock.
- Claude Sonnet 5.5 follows the same pattern, and it rejects `computer_20250124` everywhere.
- Claude Fable 5.2 and Claude Mythos 5.2 reject `computer_20251124` everywhere except Bedrock and reject `computer_20250124` everywhere. They take the toolset wherever computer use is offered.

The toolset is GA and needs no beta header, whereas `computer_20251124` and older versions are beta on every platform, Bedrock included.